**Letting Claude ask a tool for less**

Fewer rows, fewer columns and a shorter time span all shrink a tool result, and a smaller result means fewer input tokens on the Claude API. A list tool offers those controls through three parameters:

```
limit, fields, date_range
```

For lookups, the same goal is met by scoping the tool to one record. Taking a claim identifier, as `get_policy(claim_id)` does, returns far less than `get_all_policies()`, which pours everything into context. The scoped form is called a narrow accessor.